A finance analyst is asked to estimate what AI agents could change in the cost of a company's support desk. He needs two figures: how many more requests get settled without a person, and how much less time staff spend on the requests they do touch. Anthropic's case study of Zendesk gives both for customers running Zendesk's custom agents, which are agents that Zendesk customers create for their own service work and that run on Claude. Automated resolution rose by up to 10%, and human handle times fell by up to 80%. Both numbers are stated as upper limits ("up to"), so they describe the best results among customers running custom agents and are not averages.